An online code review service wants an activity log that shows which agent left each comment. The first draft keys on the agent's display name, but two customers both named theirs "Reviewer."

Claude Managed Agents supplies a better key in its workload authorization grants, which are in beta and available by request. Each grant is a short-lived JWT sent to the service's token endpoint. Anthropic sets its `sub` claim to an identifier for the agent, built from the `tenant` claim (the ID ending the customer's issuer URL) and the `agent_id` claim:

```json
{
  "sub": "wimse://identity.anthropic.com/issuers/iss_abcdefghijklmnopqrstuv/agent/agent_011CYm1BLqPXpQRk5khsSXrs"
}
```

The service identifies an agent by the combination of `iss` and `sub`. The display name arrives in the customer-set `nickname` claim, which shouldn't be used for authorization.